**Q: Can I run async tool conversations through Claude's batch processing?**

No, batch processing isn't available with async tools. In a batch, a request that includes the wait tool or `status` ends with an `errored` result. Either one is enough to cause it, so taking the wait tool out of `tools` won't rescue a request that still carries `status`.

If some entries in a batch are coming back `errored` and they were copied from an async tool workflow, look for those two things first. Run conversations that need async tools outside a batch, by calling the Messages API directly from your own async tool loop.